**The Sync automatically switch**

**Sync automatically** is a switch on a plugin marketplace that a user adds outside **Code** in Claude Desktop on third-party (3P), version 20.12914.0 or later. While it is on, Claude Desktop updates the plugins of that marketplace after each launch and then about once a day, without asking. An update can bring new hooks and programs. The switch is on by default in the window that adds a marketplace. It is off for marketplaces that the user added before the update.